The account pages of a real estate listings dashboard were designed on wide desktop monitors. A tester adds the product's connector in Claude on a phone and has to scroll sideways to find the allow button.

With signing in with Claude (beta), the pages that a connector shows during sign-up might open in a small browser window or in a phone's browser. Developers should check that they work at that size.

Those pages include the login page with its Claude button, the optional Continue with Claude page, any sign-up steps for new accounts, and the permission screen where a person allows an OAuth client to access their account. The dashboard's developer opens each one in a small window and on a phone and confirms that it can be completed.